A yoga studio owner has deliberately left several bank lines unmatched in Xero because she hasn't entered a supplier's bill yet, and she doesn't want them called mistakes. Step 2 of the month-end-prep skill in Anthropic's Small Business plugin reports such lines as a count and an amount, in this form:

```
Unreconciled bank lines:   14 lines, AUD 6,240 across 2 accounts
```

It then lists them for the owner to reconcile in Xero before the close advances, and the "Needs attention" row of the Step 6 summary block carries the count. The skill tells Claude not to present an unreconciled line as an error. It is work not yet done, and the owner may have a reason, such as a payout not yet split or a bill not yet entered. Claude names it, counts it, and lets her decide.